Laravel Boost is a development toolkit for Laravel applications, packaged as an MCP server and listed as a plugin in the Claude marketplace. Its listing says that it provides intelligent assistance for Laravel applications. The areas named for that assistance are Artisan commands, Eloquent queries, routing, migrations, and framework-specific code generation. As an MCP server, it is the component through which Claude gains direct access to the Laravel application being developed.